Check your model ID against this set: `claude-fable-5-2`, `claude-mythos-5-2`, `claude-fable-5-1`, `claude-mythos-5-1`, `claude-fable-5`, `claude-mythos-5`, `claude-opus-5-6`, `claude-opus-5-5`, `claude-opus-5`, `claude-sonnet-5-6`, `claude-sonnet-5-5` and `claude-haiku-5-5`. These twelve cover the Fable, Mythos, Opus, Sonnet and Haiku families of Claude. A match means the model is supported for retrying a refused request on another model, the technique of catching `stop_reason: "refusal"` in your code and resending to a second model.